A junior accountant asks Claude Code to show his company's TRES Finance configuration, and the request comes back refused with a 403. He wonders whether he mistyped something or whether the service is down.

According to the tres-settings-management skill in the TRES Finance plugin, a 403 or "Permission denied" response from the TRES MCP GraphQL API means that the user lacks the `admin:*` permission. The problem lies in what his account is allowed to do. The resolution the skill lists is to contact the org admin, who can grant the access. So his next step is a message to whoever administers the organization in TRES, asking for `admin:*`, after which he can retry a query such as:

```graphql
query { admin { organizationSettings { costBasisStrategy } } }
```